**Member Access and Claude Tag**

Member Access is how Claude Tag is granted to members. Claude Tag is the beta on the Team and Enterprise plans for working with Claude inside Slack, and its Member Access grant is role-based, like that of any other Claude surface. A separate choice determines which Slack channels Claude itself can access, and that choice is made channel by channel.